**Comparison: a budget on one session versus a budget on a scheduled deployment in Claude Managed Agents**

Spending limits in Managed Agents can be set in two places, and the rules for editing them differ.

*On a single session.* The budget is an optional hard ceiling supplied when the session is created. The platform prices the session's consumption continuously at public list rates and stops issuing model requests when this list cost reaches the cap. In the Python SDK it looks like this:

```python
session = client.beta.sessions.create(
    agent=AGENT_ID,
    environment_id=ENVIRONMENT_ID,
    budget={
        "type": "limit",
        "max_list_cost": {"amount": "2500", "currency": "USD"},
    },
)
```

The amount is in cents, making this a $25.00 ceiling, and `type` is `"limit"` in every case.

*On a scheduled deployment.* A deployment fires sessions, and it can hold a budget of its own. That budget is copied onto each session the deployment fires.

The two diverge on a few questions.

**Can a budget be added where none exists?** Not on a session: one created without a budget answers such an update with a 400. For a session that has a budget, the only accepted updates are a changed cap or a removal.

**Can it be taken away?** Yes for both. A session drops its budget through an update with `budget: null`, and the resulting `session.updated` event reports this by carrying `budget: null` itself. A deployment's budget is clearable.

**Can it come back afterwards?** A deployment's budget can be added again after clearing. A session's cannot, so removal is permanent for that session, and anyone who wants looser but still bounded spending should change the cap.

Neither mechanism is the Messages API's `task_budget`, which is advisory, counted in tokens, and used by the model to pace itself within one agentic loop.